`anthropic_beta_claude_tag_slack_channel`, `anthropic_beta_claude_tag_slack_workspace`, and `anthropic_beta_claude_tag_bundle_target` are the three Claude Tag resources in the Anthropic Terraform provider. The first covers a channel's setup, settings, and removal. The second manages a Slack workspace's settings. The third is a Bundle target, which attaches a Bundle to a channel or workspace. None of them creates a Bundle or connects a workspace; you can do both in claude.ai. The Claude Tag API behind them is in beta and open to Claude Enterprise organizations only.